**I'm new to cross-posting and dread rewriting the same caption for LinkedIn, X and Instagram. Can the Hermoso plugin in the Claude marketplace adapt it for me, and who actually writes those versions?**

It can, when you ask. With the Hermoso Social Scheduler plugin, you can give one caption and ask Hermoso to fit it to each channel, meaning each connected account you are posting to, such as LinkedIn, X or Instagram. The listing discloses that the adapted version is written by an AI model, though it does not name which model. You still see the result before it goes out, because the listing also says that each post and change is shown as a preview and runs only after you approve it.